# Tabletop exercise: a research preview MCP tunnel is exposed

Use this script to rehearse a credential leak on a research preview MCP tunnel in claude.ai. The facilitator reads each prompt and compares the team's reply with the model answer.

**Round 1: "The tunnel's page has a Beta badge. Which steps apply?"**
The badge doesn't decide it. The team should look at the banner or the token on the page.

**Round 2: "There's no banner and no Beta token, only a Tunnel token."**
That appears when the organization lacks access to MCP tunnels. The team should test what the token allows. If its value can be shown, the "This is a beta tunnel" steps apply. If it can only be rotated, the **Beta token** steps apply.

**Round 3: "The value can be shown. Cut off access."**
An Owner opens the **Tunnels** page and revokes every active Tunnels API key with **Manage keys** under **Tunnels API**. Next, at claude.ai/admin-settings/connectors (**Organization settings > Connectors**), an Owner removes each custom connector that points at the tunnel domain. The Owner then archives the tunnel, and someone should say aloud that archiving is permanent. Notifying Anthropic comes last.

**Round 4: "The host running the tunnel may have been exposed, and so may an Owner's account."**
Archiving doesn't finish the response. Possible exposure of a private key, cluster, or host calls for the compromised MCP tunnel response. That response also covers the Owner's account.

**Round 5 (variant): "Only an Owner's account could be exposed."**
After the archive steps, the team secures the account and checks each tunnel.